During a long robotics simulation tuning session, an agent asks a stronger model for direction many times. Each consultation covers an ever longer history, and the developer wants the earlier part reused instead of charged at full price again.

Advisor-side prompt caching does this. The advisor tool (beta on the Claude Messages API, header `advisor-tool-2026-03-01`) lets an executor model consult an advisor model, and a `caching` field on the tool definition caches the advisor's own transcript across calls within the same conversation. In Python:

```python
tools = [
    {
        "type": "advisor_20260301",
        "name": "advisor",
        "model": "claude-opus-5-6",
        "caching": {"type": "ephemeral", "ttl": "5m"},
    }
]
```

This layer is independent of the executor's own `cache_control` breakpoints. It breaks even at roughly three advisor calls per conversation, which fits long loops like this one. The setting should stay the same from the first request to the last.